**A session waiting for a runner that was never started**

When your platform rejects a workload, perhaps over quota, yet the `spawn-runner` hook still exits 0, the session waits with no runner coming. This can arise in Claude Code self-hosted environments, a public beta for Team and Enterprise plans, after `set -e` makes the shell hook stop at any non-zero command, such as a lookup that finds nothing. Commands allowed to fail need handling: use one as an `if` condition when its outcome matters, or neutralize it when the outcome is unused. The neutralizing suffix, which the submit command must never carry, is `|| true`.